Elena prepares valuation notes for an investment committee, and every figure she presents has to come from the company's own filings. Her habit has been to comb through each AI-drafted analysis hunting for numbers that were estimated rather than disclosed.

A boundary in the prompt addresses this at the start. When she asks Claude for a financial analysis of uploaded filings, she adds an instruction telling it to stay inside those documents rather than estimating around them:

```
Work only from the documents I've uploaded; where the filings don't support a number, say so instead of estimating.
```

The sentence sits alongside the rest of her request, which states the decision, names the documents and lists the deliverables. It asks Claude to point out an unsupported number openly. Elena still traces any claim that changes the valuation back to the filing it came from.